A developer whose Model Context Protocol (MCP) server needs to call a language model can connect the server straight to an LLM provider API. The server then fully controls which model it uses, which parameters it sends and how it streams. This direct integration is the route that SEP-2577, created on 2026-04-14, offers in place of Sampling (`sampling/createMessage`), the deprecated feature that obtains completions by way of the client.